**`provider: anthropic` with `api_key` in the Claude apps gateway**

An `upstreams` entry with `provider: anthropic` sends the Claude apps gateway's inference to the Anthropic API. In its minimal form it needs only an `auth` block holding an API key from the Claude Console. `base_url` can be left out, because it defaults to `https://api.anthropic.com`. In the example, `${ANTHROPIC_API_KEY}` is an environment variable reference that the gateway resolves at boot.

```yaml
upstreams:
  - provider: anthropic
    auth:
      api_key: ${ANTHROPIC_API_KEY}
```